A product engineer at a sporting-goods chain has a customer assistant up and running. This sprint she must teach it one more job from the team's first-release list, and she would rather not connect everything by hand or ship it untested.

In commerce-builder, the Claude Code plugin from Anthropic's anthropics/commerce-agents repository, the command for this is:

```text
/add-commerce-flow <flow>
```

She puts the flow she wants in place of `<flow>`. The command adds one shopping or merchant flow to an existing agent and does three things: it copies the flow's skill, wires the tools that the flow calls, and authors its first eval cases. Because each run adds a single flow, she repeats it for each flow in her v1 index. The command reads the `## Commerce agent decision record` section of her project's `CLAUDE.md` instead of asking again about what the scaffold or review already learned.